The formula injection defense of the integration-management skill, in Anthropic's corporate-legal plugin, consists of two measures for spreadsheet output. The first is to prefix a cell with a single quote so that it is displayed as text and not executed:

```
'=SUM(A1:A10)
```

The second, for CSV, is to also escape embedded commas, double quotes and newlines with RFC 4180 quoting. The defense applies to every cell containing text from a document, a tool result or a user paste. Column headers the writer controls and values it computes are safe.